**Maintenance checklist for a Claude design system**

Use this list when a brand changes after its design system, the page that gives Claude your colors, type and components, has been set up. Design systems are in beta on Pro, Max, Ultra, Team and Enterprise plans.

- **Adjusting a token value, a note or the overview text:** edit it on the design system's page, where these save as you go. Fonts and assets are editable there too.
- **Adding a theme or altering a component's code:** ask Claude in the conversation beside the page.
- **Updating a design system that came from code:** make the change in the code first, then sync from GitHub again. Your notes and page edits are kept.
- **Introducing a new typeface:** upload its files in the Typography section. A font that is only named on the page, with no file behind it, is one Claude can't use, and other fonts replace it in the results.
- **Editing a system migrated from standalone Claude Design (claude.ai/design):** on-page preview and editing of each section come after a final step. The design system's owner opens it, selects Finish the migration and sends the request to Claude, pasting it into a conversation if a message says it was copied. Claude then reorganizes the files. In the meantime, asking Claude for changes still works.
- **Refreshing finished work:** updating the design system doesn't alter decks and designs already made, because each holds a copy from the time it was created. Ask Claude to update the ones that need the new version.